**Q: On Microsoft Foundry, can I flip Claude Opus 5.5 between fast and standard with the `speed` field? Using self-hosted Claude Managed Agents.**

Not with `foundry`. There, fast mode is a separate model, `claude-opus-5-5-fast`. Every request to it runs in fast mode and costs more than the standard price, so the agent's model choice decides the speed.

First deploy `claude-opus-5-5-fast` in Microsoft Foundry under exactly that name. Next, add its ID to your settings file and apply the change:

```yaml
models:
  settings:
    claude-opus-5-5-fast: {}
```

Finally, set each agent's model to `claude-opus-5-5-fast` and omit `speed` (`Speed` in C# and Go). Avoid setting `fast_supported` on the standard `claude-opus-5-5` model, since every turn then fails for agents that request fast mode.